A consultancy has finished a client project, and its director, Owen, wants the project's GitHub organization detached from the firm's Claude organization for good. He holds the Owner role, which this action requires.

On the Git providers page at claude.ai/admin-settings/source-control (Team and Enterprise plans), he opens that organization's row menu and picks **Unlink from this workspace**. The link ends, but the Claude GitHub App remains installed on the GitHub organization. With the app still there, the organization can be linked again, for instance when a member who owns it signs in with GitHub.

Owen has two ways to prevent a relink. He can limit which accounts can be linked by turning on **Only allowed accounts can be linked** and leaving this organization off the allowed list. Alternatively, he can uninstall the Claude GitHub App from the organization on GitHub.